# Decision Guide: What Governs a Material Contracts Schedule

The material-contract-schedule skill, in the corporate-legal plugin of Anthropic's claude-for-legal repository, gives Claude rules for deciding which contracts are listed on a purchase agreement's disclosure schedule. This guide sets them out by situation. A "prong" is one of the conditions in the agreement's definition of Material Contract.

**A contract meets one prong and no others.** It is scheduled. The purchase agreement's definition controls, and the skill applies it mechanically to any contract that meets any prong.

**The practice's thresholds and the agreement disagree.** The agreement's definition wins. The skill loads materiality thresholds from `~/.claude/plugins/config/claude-for-legal/corporate-legal/CLAUDE.md` alongside the purchase agreement draft and the contract-level findings from diligence-issue-extraction, but it tells Claude to use the agreement's version where they differ.

**The deal is a stock deal, an asset deal or a merger.** The skill notes that the structure can change how a prong is interpreted.

**The deal touches healthcare, defense, financial services, telecom or government contracting.** These regulated-industry overlays can add consent requirements that live outside the purchase agreement. Claude is told to research the applicable anti-assignment or novation rules and cite the controlling rule. The skill's examples are federal contracts, government contracting novation and sector-specific consent statutes.

**The contract is a borderline case.** A person decides. The skill lists three cases to flag for human decision:

- The contract falls just below the dollar threshold yet is important to the business.
- The contract satisfies a prong but is being terminated regardless.
- The arrangement is an oral agreement or side letter that may or may not count.